**Relative paths in a marketplace token command**

A relative path to a token script won't be looked up in the user's project when Claude Code generates headers for a plugin archive download. It resolves against the configuration directory, `~/.claude` or `CLAUDE_CONFIG_DIR`, because that is the command's working directory. An absolute path such as `/opt/bin/mint-registry-token.sh`, or a command found on `PATH`, avoids the problem. The shell is `cmd.exe` on Windows and `sh` otherwise. All of this describes `headersHelper`, available from Claude Code v2.1.238 on plugin entries and marketplace `url` sources.